**Claude Tag: deal status from the CRM and the channel**

Claude Tag, which a team adds to a channel as @Claude, can report on the status of a deal when a CRM is connected to that channel. The people working on the deal ask in their own channel, and Claude builds its reply from two inputs: the CRM record and whatever the team has said about the account in that channel. The CRM connection is the condition for this, since the record half of the answer comes through it.